Deepak is building a booking assistant for a small tour agency. When an agent picks a departure airport and starts typing the arrival, the suggestions include places that can't be reached from the chosen airport. His code sends the server only the letters being typed.

The Model Context Protocol (MCP) handles this inside the `completion/complete` request, which asks a server that declares the `completions` capability to suggest values. When a resource template (a parameterized URI) has several parameters, the client should put the values already resolved into `context.arguments`, so the server can narrow its list. For `travel://flights/{origin}/{destination}`, the relevant part of `params` is:

```json
"argument": { "name": "destination", "value": "Bar" },
"context": { "arguments": { "origin": "JFK" } }
```

Knowing that `origin` is `JFK`, the travel server suggests `BCN` (Barcelona) and `BGI` (Barbados), two airports that both have flights from JFK.